**Q: My seeding script adds memories to an existing memory store on Claude Platform on AWS. It's creating things, so `CreateMemoryStore` is the permission, isn't it?**

No, adding a memory needs `aws-external-anthropic:UpdateMemoryStore`. That AWS IAM action covers five routes:

```text
POST   /v1/memory_stores/{id}
POST   /v1/memory_stores/{id}/memories
POST   /v1/memory_stores/{id}/memories/{id}
DELETE /v1/memory_stores/{id}/memories/{id}
POST   /v1/memory_stores/{id}/memory_versions/{id}/redact
```

In order, they update the store, create a memory, update a memory, delete a memory and redact a memory version. `CreateMemoryStore` authorizes only `POST /v1/memory_stores`, which makes a new store. This mapping affects wildcard denies too. Denying `aws-external-anthropic:Create*` still lets a principal create individual memories, and denying `aws-external-anthropic:Delete*` still lets it delete memories and redact versions.